Reviewing a colleague's Kotlin chatbot, Hannah notices that the output limit is ten thousand tokens although the bot's answers run to a paragraph or two. She suggests cutting it to a few hundred.

The value is deliberate. The Kotlin client in the Model Context Protocol (MCP) "Build an MCP client" tutorial defines three constants:

```kotlin
private const val MODEL = "claude-haiku-5-5"
private const val MAX_TOKENS = 10_000L
private const val MAX_TOOL_TURNS = 10
```

The model `claude-haiku-5-5` thinks adaptively unless told otherwise, and `max_tokens` caps the thinking plus the reply together. The limit therefore has to leave room for both, and sizing it to the visible answer alone ignores the thinking. `MAX_TOOL_TURNS` is a separate limit: the client loops, running the tools that Claude requests and sending back the results, until Claude answers without tool calls or ten turns are reached.